cURL, the `ant` CLI and the Anthropic SDKs divide header work differently in customer-owned storage setup on Google Cloud Storage (Enterprise Frontier Safeguards, beta). A cURL call writes out all three headers:

```
authorization: Bearer $ANTHROPIC_AUTH_TOKEN
anthropic-version: 2026-10-21
anthropic-beta: efs-2026-10-01
```

The CLI and SDKs send the credential and `anthropic-version` on their own. They add the beta header only to requests on an External Storage, Anthropic's record of your bucket, and leave it off workspace requests that set `inference_data_privacy`.